**Claude Agent SDK (formerly the Claude Code SDK)**

The Claude Agent SDK is the current name of Anthropic's SDK that was previously called the Claude Code SDK. Both the TypeScript and the Python versions carry the new name. Anthropic changed the name because the SDK has broader capabilities than the old label suggested: it serves for building AI agents in general, including agents whose work goes beyond coding tasks. The SDK's documentation was reorganized along with the rename.